**When the window is smaller than the model's**

Running a model with a 1M-token context window, Omar hard-coded one million as the denominator of his app's usage meter. His meter shows a much lower percentage than the `/context` report, and he suspects a bug.

The denominator is the likely cause. In the TypeScript Agent SDK, the structured `/context` report is `SDKContextUsage` (exported from v0.3.232). Its `raw_max_tokens` field is the window that Claude Code measures `total_tokens` against. That value is the model's context window, or the lower auto-compact window when one applies. Examples of a lower window are one that Omar sets himself and the 200K boundary that Claude Code applies to some models with a 1M-token window.

Omar should replace his constant with `raw_max_tokens`, or display `percentage`, which is `total_tokens` as a rounded percentage of `raw_max_tokens`.